### A paused turn contributes only an assistant message

When an application copies a streamed tool conversation into its own list, a turn in which Claude called the application's tools adds two entries: the assistant message and the user turn holding the `tool_result`. A paused turn, marked by the Claude API stop reason `pause_turn`, adds only the first. In the Python SDK's beta tool runner, the second entry comes from `runner.generate_tool_call_response()`, so its result goes into the list solely when it is not `None`.